**Q: I'm tired of rotating secrets. Can Claude Code Action reach the Claude API without my keeping a long-lived key in GitHub?**

It can, through Workload Identity Federation (WIF). With WIF, Claude Code Action (`anthropics/claude-code-action`) takes the OIDC token that GitHub Actions issues to the workflow and exchanges it for a short-lived Anthropic access token. That access token is what authenticates the action to the Claude API.

Because the credential comes from this exchange, there is no `ANTHROPIC_API_KEY` secret to create, store or rotate. WIF needs a one-time setup in the Claude Console by someone with admin access to the Anthropic organization, and the workflow must grant the `id-token: write` permission so the action can fetch the GitHub OIDC token.